**Legacy ZDR: no safeguards at all and nothing ever stored?**

Both halves need correcting. Legacy ZDR is Zero Data Retention that has real-time safeguards. What it lacks is automated safety monitoring, the automated systems that look for misuse patterns across many requests. On storage, Anthropic doesn't keep prompts or responses once the API response has been returned, with an exception for cases where it's needed to comply with law or combat misuse. Enterprise Frontier Safeguards (EFS, in beta) is also ZDR, but it includes automated safety monitoring, which analyzes data stored in your own cloud account and leaves the findings for your team to review.